**Resumed sessions as memory for a scheduled agent**

Repositories keep changing after they are reviewed, and the new changes can carry problems that no earlier pass flagged. "Build a scheduled repository reviewer," a Claude Cookbook recipe published August 26, 2026, gives this recurring work to an agent written in Python with the Claude Agent SDK. The agent is read-only and runs unattended on a schedule that you pick. On each run it sweeps the repository and returns a schema-validated verdict and findings that a program can parse.

Continuity comes from the resumed session, an Agent SDK feature set through `ClaudeAgentOptions(resume=...)`. A resumed session opens with the whole prior pass already loaded, meaning both the findings that the reviewer reported and everything that it read. The session itself holds that history, so you build no separate store for it. Resuming is one design choice for a scheduled reviewer, and other jobs are better served by starting fresh.

Runs come in two kinds. The first is a full baseline review of the repository. Each run after it resumes the previous run's session, begins from the findings already on record, and writes a short follow-up. That follow-up echoes the prior review's findings, which shows that the history really carried over.

Nobody is present to approve tool calls or stop a long run, so the agent is configured for a scheduler. It runs under `permission_mode="dontAsk"`, a mode that never prompts and denies anything not pre-approved. The options `max_turns` and `max_budget_usd` are both set to bound each run.